**Restricting MCP servers across an organization**

An administrator may want developers to connect Claude Code only to certain Model Context Protocol (MCP) servers. Reading a project's `.mcp.json` file won't settle the matter, since servers can also come from other scopes, claude.ai connectors and plugins. Two controls are available. Claude Code's permissions can be set up to cover MCP servers, and the restriction on which servers run in the organization is made through managed MCP configuration.